**Zoom Phone API: base URL and official spec location?**

The base URL is `https://api.zoom.us/v2`. The canonical definition of the endpoints is the OpenAPI JSON published on the Zoom API Hub:

```
https://developers.zoom.us/api-hub/phone/methods/endpoints.json
```

Both values are listed in the Phone reference file of the Zoom plugin for Claude, which lives in the anthropics/knowledge-work-plugins repository. According to that file, its endpoint methods and paths are generated from the `paths` object of the official Zoom API Hub document. Paths in the reference, such as `/phone/account_settings`, are written without the base URL. For authentication details, the file points to a separate `authentication.md` reference.